A furniture retailer's support team has grown from three people to thirty, and Devon, who manages it, feels the old inbox software can no longer keep up. He wants routine questions handled start to finish without a person, yet he doesn't want his staff working in a separate system when a hard case comes up.

Richpanel, listed in the Claude marketplace as Richpanel AI, describes itself as "the AI-native helpdesk" and is aimed at this arrangement. By Richpanel's account, AI agents resolve customer conversations end to end, while the human team handles the exceptions in the same inbox. Richpanel says it is "built for support teams that outgrew their helpdesk," which matches Devon's complaint. Under that design, his agents would see the exceptions in the inbox where the AI agents also work, rather than in a second tool.